**researcheraccess@anthropic.com**

The address researcheraccess@anthropic.com is the contact for urgent issues with Anthropic's External Researcher Access Program, which provides free API credits for high-priority AI safety and alignment research. An example of such an issue is suddenly running out of credits before a major conference. Anthropic will not respond to an email whose question is already addressed in the program's FAQ.